**I need to estimate the Claude Opus 5.6 upgrade this sprint and actually do it next sprint. Can Claude help with both halves?**

Yes, with a separate prompt for each. This sprint, ask Claude for a list of what the move to Claude Opus 5.6 would break, with your code left untouched:

```text
/claude-api list what breaks moving to claude-opus-5-6. Don't edit code.
```

Use that list to size the work. Next sprint, have Claude migrate the existing project with this prompt:

```text
/claude-api migrate this project to claude-opus-5-6
```

The first prompt only asks for a report, while the second asks Claude to carry out the migration.